A field inspector starts work in a newly formed unit. His agency login works for other systems, yet he cannot sign in to the agency's Claude deployment, while staff in older units get in without trouble.

In Claude for Government, routing rules decide which organization each person joins, an organization being a group of users who share seats and policies. A new person who does not match any rule cannot sign in until a rule is added that covers them. If no rule covers the inspector, adding one removes that block.

Editing rules calls for care, because a rule change can also move people who already have an account. An administrator who alters an existing rule to include the inspector should consider which current users the change could move.